**Writing raw JSON, no SDK. What must the payload look like once a conversation has been compacted?**

After on-demand compaction (the Claude API beta in which your application requests a summary), every later Messages request needs the `compact-2026-09-04` beta header and exactly one `compaction` block, at the very front of `messages`. One valid layout gives the block its own assistant message:

```json
{
  "model": "claude-opus-5-6",
  "max_tokens": 2048,
  "messages": [
    {"role": "assistant", "content": [{"type": "compaction", "content": "...", "signature": "..."}]},
    {"role": "user", "content": "Now do the same for Ingredient."}
  ]
}
```

The other layout makes the block the first content block of the first message, and that message's role can be `user` or `assistant`. Fill `content` and `signature` with exactly what the API returned.